**Model training and retention for Claude Code organizations**

Claude Code code and prompts aren't used by Anthropic to train models on Team, Enterprise, Claude API, and cloud provider plans. Retention is a separate matter. The API provider an organization chooses, such as Claude for Teams or Enterprise, Claude Console, Amazon Bedrock, Google Cloud's Agent Platform, or Microsoft Foundry, determines its data retention and compliance posture.